**Specifications, dependency analysis and strategy context for agents**

Critical path, bottlenecks and cycles are the parts of the dependency graph analysis that AI agents such as Claude Code and Cursor can get from one plugin in the Claude marketplace. The same connection delivers workspace strategy context, along with structured specifications that set out objectives, outcomes, constraints and edge cases. According to its listing, all of this reaches the agents through the Pathmode MCP Server.